Rosa is building a language-tutoring app and drafted her lesson prompts by chatting with Claude Sonnet 5.5 on claude.ai. Before she writes the standing instructions for her own product, she wants to see what instructions the model was already working under during those chats. Her workaround so far has been to ask the model to recite them and to guess whether the reply is accurate.

She can read the text directly. Claude Platform's release notes publish the system prompt, the instructions set ahead of a conversation, that Claude Sonnet 5.5 uses on claude.ai and in the Claude apps. The address is https://platform.claude.com/docs/en/release-notes/system-prompts/claude-sonnet-5-5.

The final part of the URL, `claude-sonnet-5-5`, is the same string as the model's ID on the Claude API. The page covers this model on claude.ai and the Claude apps, which is exactly where Rosa ran her experiments.